Effort, set in the Anthropic Python SDK through `output_config`, was one of the cost levers tested in the Claude Cookbook notebook "Cost Optimization on the Claude API" (August 9, 2026).

```python
output_config={"effort": "medium"}
```

With prompt caching on and Opus as the model, the insurance-claims agent in the saved run scored 10/10 in every trial at all three levels. Cost per task went from about $0.15 at high effort to about $0.137 at medium and about $0.121 at low.